A team choosing between two Claude models discovers that its eval references were generated by a model. If the generator is one of the two candidates, those references cannot serve as gold for that comparison. More generally, similarity to model-written references rewards imitating whichever model wrote them. Two remedies exist: get a person to verify a sample of the references first, or replace similarity scoring with a rubric or a pairwise judge.